Hannah administers an outbound proxy that forwards only the HTTP headers on her allow list. A product team at her company, a platform that Anthropic has approved for the purpose, wants to read Anthropic's lists of qualifying organizations, and she must decide which headers to let through.

The team will call the Claude API's Get Eligibility List endpoint, `GET /v1/user_profiles/eligibility_lists/{eligibility_list_id}`, a beta endpoint that reads one version of the list of organizations meeting an Anthropic policy's definition. It accepts three optional headers: `anthropic-version` (a string), `anthropic-beta` (an array of AnthropicBeta values) and `anthropic-workspace-id` (a string). The endpoint's example requests send these two values:

```
anthropic-version: 2026-10-21
anthropic-beta: platform-efs-attestation-2026-11-05
```

Hannah adds all three names to her list. The example call to `api.anthropic.com` also carries the API key in an `Authorization: Bearer` header, so she allows that one too.